A personal skill in Claude Code is stored under your home directory:

```text
~/.claude/skills/<skill-name>/SKILL.md
```

Claude Code loads it in all of your projects on that machine, so a procedure you write once in `SKILL.md` is available whichever repository you open there. The personal location has a limit: Cowork sessions and cloud sessions don't load skills from it.